The top-level Helm value `networkPolicy.egress.mcpServers` needs an entry for your MCP server when the egress policy of the Claude Enterprise MCP tunnel chart is on. Check it if the proxy logs `upstream connection failed` or `DNS lookup failed` for that server. Take care with an empty list: its first entry ends the default rule that allows all pods in the release's namespace, so add your other servers in the same edit.